A typo in `ANTHROPIC_PROFILE` surfaces as a failure in v1 of the Claude API TypeScript SDK, `@anthropic-ai/sdk`, where v0 moved past the missing profile. The first request throws an `AnthropicError`. Version 1 also reordered the last two lookups, so workload identity federation variables are tried before the active on-disk profile, which v0 tried earlier. Both the new order and the same error apply to an argument-free call of `loadConfig()`.